**Claude as an extension of GitLab team members' expertise**

Claude was described by GitLab's Taylor McCaslin as a tool that extends what team members already do. In Anthropic's Claude Enterprise case study, McCaslin said: "Claude offers our team members a tool that feels like an extension of their work and expertise, allowing us to take on more complex tasks and deliver greater impact while ensuring GitLab's IP remains private and protected." IP here means intellectual property.